A program manager at a logistics company is drafting the project plan for an AI agent. She has an end date for every phase and wants to put the last one on the day the agent is approved.

That date would be too early under the playbook of Anthropic's forward deployed engineering (FDE) team. Its five phases end with Phase 5, called Sustain, which begins once the agent is signed off. Its purpose is to roll the agent out and keep it working, and it has two steps: step 12, Plan the rollout, and step 13, Maintain the agent.

Phases 1 to 4 each come to an end. Phase 5 does not end until the agent is retired. Her plan should therefore show sign-off as the close of Phase 4 and show Sustain as work that continues for as long as the agent is running.